**Experienced Terraform user here, thinking about blast radius.** Several teams' jobs execute on the same runner. If a long-lived Anthropic organization admin credential lives in that runner's environment, what could get at it?

More than the Anthropic provider could. Within the same Terraform configuration, three other kinds of code can read credentials from the environment: provisioners, external data sources, and other providers. For that reason, don't keep a long-lived organization admin credential on a shared runner.

For organization resources on the Claude API, you have two alternatives. An organization admin can sign in at a terminal with `ant auth login --profile admin --scope org:admin`. A pipeline can use a Workload Identity Federation profile whose rule grants `org:admin` and targets a service account whose `organization_role` is `admin`.